# A preview as a state machine in Claude Managed Agents

Event deltas (beta, header `managed-agents-2026-04-01`) let a client display an `agent.message` while it is being generated. Each preview can be modeled as a small machine with three states, with one machine per previewed event.

**The surrounding rhythm.** `session.status_running` appears once, when the turn opens. Previews follow a shorter cycle, the model request. In a turn that completes normally, each request yields `span.model_request_start`, `event_start`, the `event_delta` events, the buffered `agent.message` and `span.model_request_end`, in that order. Other buffered events on the connection are interleaved with the preview events.

**Absent to open.** `event_start` creates the machine, named by `event.id`. A connection emits at most one `event_start` per `event_id`, so a machine is created only once there.

**Open to open.** Each `event_delta` selects its machine by the top-level `event_id`. Inside `delta`, whose `type` is `content_delta`, `index` gives the content block and `content.text` gives the new fragment (`content.type` is `text`). Append the fragment to the entry at `(event_id, delta.index)`; the first delta for an index creates the entry.

**Open to closed.** The buffered `agent.message` closes the machine whose name equals its `id`. Throw away the accumulated text and render the message's content. This is safe because the buffered event is the last thing the connection delivers for that `id`. `span.model_request_end` closes any machine still open.

The machine's name must be the previewed event's identifier, since `event_start` and `event_delta` carry no `id` or `processed_at` of their own. All three transitions see the same value under different field names.